**Q: Which Claude models have the deepest discount on prompt cache reads?**

A: Measured as a share of base input price, Claude Fable 5.2, Claude Mythos 5.2, Claude Fable 5.1, and Claude Mythos 5.1 do: a cache read on those models costs 2.5% of base input. The next tier is 5%, which applies to Claude Opus 5.6, Claude Opus 5.5, Claude Sonnet 5.6, and Claude Sonnet 5.5. Other models charge 10%.

A smaller percentage doesn't always mean fewer dollars, because the base prices differ. Claude Fable 5.2 at 2.5% of $8 per million input tokens comes to $0.20, the same as Claude Opus 5.6 at 5% of $4, while Claude Sonnet 5.6 at 5% of $2 comes to $0.10.